**Q: Before I touch any code, is there an account-level setting that could block a move from Claude Opus 5 to Claude Fable 5.2?**

Yes, data retention. Claude Fable 5.2 requires 30-day data retention. On the Claude API, if the organization or workspace sending the request doesn't have 30-day retention, the call comes back as a 400 `invalid_request_error`.

Claude Opus 5 is available under a legacy zero data retention (Legacy ZDR) arrangement, so working Opus 5 traffic doesn't tell you whether Claude Fable 5.2 will work. Claude Fable 5.2 is unavailable under Legacy ZDR unless Anthropic expressly authorizes it. An organization on Legacy ZDR should first enable 30-day retention for the workspace, or confirm eligibility with its Anthropic account team.